# Debugging log: a PHP tool check fails while API calls keep working

**Setup.** An application moved to v1 of the Claude API PHP SDK, the release that uses API version `2026-10-21`. It builds a code execution tool and later inspects it:

```php
$tool = CodeExecutionTool20250825::with(allowedCallers: [AllowedCaller::DIRECT]);

in_array(AllowedCaller::DIRECT, $tool->allowedCallers, true);
```

**Observation.** The `in_array` call now returns false. No exception appears anywhere.

**First suspicion: `with()` rejects enum cases.** Ruled out. In v1, `with()` and setters such as `withAllowedCallers()` continue to accept an enum case or the value behind it.

**Second suspicion: the request body changed.** Ruled out. The SDK sends the same JSON as before.

**Third suspicion: response parsing changed.** Ruled out. Objects that the SDK builds from a response are not part of this change, and `$tool` was built locally anyway.

**Cause.** The difference lies in what the object holds. Versions before v1 kept a case exactly as it was passed in. Version 1 keeps the value of that case, which agrees with the types that the properties already declared. The array in `$tool->allowedCallers` therefore holds the value of `AllowedCaller::DIRECT`, and a comparison with the case itself comes out false without throwing.

**Fix.** Compare with the case's value:

```php
in_array(AllowedCaller::DIRECT->value, $tool->allowedCallers, true);
```

**Follow-up.** The construction line needs no edit. The places to review are those that pass an enum case into an SDK object, read the property back, and compare it with a case.